A replacement install is how an MCP tunnel in Claude Enterprise moves to another certificate option. You set up a second install that uses the new option, and it takes over from the install that is running. The two overlap for part of the change. As long as both are connected, any request can go to either one, and each of them counts toward the tunnel limits. Finish any certificate authority (CA) replacement before you begin.